**My replacement system prompt for Claude Code is mostly fixed instructions plus some context that changes every run. Can the fixed part be cached separately?**

Yes. In the text you pass with `--system-prompt` or `--system-prompt-file`, put a line containing only `__SYSTEM_PROMPT_DYNAMIC_BOUNDARY__` between the two parts:

```text
Instructions that are the same on every run.
__SYSTEM_PROMPT_DYNAMIC_BOUNDARY__
Context that changes per run.
```

Everything above the marker gets its own cache breakpoint, so the unchanging instructions belong on top and the per-run context below. Nothing else can share the marker's line. This requires Claude Code v2.1.275 or later, and some setups need v2.1.334 or later.